A data analyst named Rafael runs a nightly script that calls the same Model Context Protocol (MCP) tool with the same arguments. It worked for weeks, then failed because the result came back structured differently. A colleague using another client saw yet another structure.

The MCP Core Primitives Working Group describes this as the "tool result stability" problem. Its charter, dated 2026-11-11, stated that client implementations have no stability guarantee for tool result types. An identical tool with identical inputs can yield different result schemas in three ways: from one call to the next, over time, and from one client to another. A schema here means the structure of the returned data. Rafael's script assumed a promise that client implementations did not have as of that date. Stability is one of three tool result problems the group focuses on, alongside shape and audience.